**What cleanup should happen to stored attestation activities before the Security posture comparison?**

*I'm writing the pre-filter and don't want to drop or miscount anything.*

Two rules apply to the activity's own fields in the Compliance API's Security posture daily check, which compares stored Activity Feed activities with the endpoint's current results.

Keep only activities whose `action` is `attested`, `changed`, `renewed`, `cleared`, or `lapsed`. Leave any other out of the whole check, and flag each new `action` value for review once.

Also, count an activity that names `mdm_cowork_required_organization` as one for `mdm_chat_required_organization`. In Python:

```python
KNOWN_ACTIONS = {"attested", "changed", "renewed", "cleared", "lapsed"}
ALIAS = {"mdm_cowork_required_organization": "mdm_chat_required_organization"}

control = ALIAS.get(activity["control"], activity["control"])
```